**New abilities nobody granted**

One morning a sales team's meeting-prep agent could delete contacts. The vendor of its CRM's MCP server had shipped a new tool, and the agent gained it with no change on the developer's side.

That is the default in Claude Managed Agents (beta): an MCP toolset switches on every tool its server exposes. The fix is to set `default_config.enabled` to `false` on the MCP toolset (`defaultConfig.enabled` in Java and PHP, `DefaultConfig.Enabled` in C# and Go) and enable the wanted tools by name. Whatever the server adds afterward stays off. MCP servers that the agent never uses should be removed from it altogether.

Custom tools need the same restraint, applied in a different place. The team's own application runs them, so that application should validate the input of each call and restrict what the tool is able to touch.